Under the heading "Common Forum Questions", the iOS Meeting SDK pointers page (`references/ios.md`) of the Zoom plugin, in Anthropic's knowledge-work-plugins repository, names three questions. They are quoted as "How do I initialize the iOS Meeting SDK?", "What permissions/entitlements do I need for camera/mic?" and "How do I customize UI vs default UI?". Together they cover starting up the SDK, camera and microphone access, and the choice between a custom and the default interface.